**Who actually pulls the trigger on a workflow run in Claude Managed Agents, me or the model?**

The agent does. Once dynamic workflows are on (beta, `multiagent_20261001` type, not on Amazon Bedrock), the agent determines whether and when to start a run, which is a background program coordinating many agents. Your influence is through words: describe when a run is wanted in the system prompt or in the `user.message` that carries the task.

You can request a plan first, for example "Before you start a run, describe its phases and how many agents each one runs. Then wait for my go-ahead." Treat that as guidance only. The platform has no approval step ahead of a run, so nothing enforces the wait.